Ingrid, an architect, selected a dozen drawings and one shared folder at `\\server\share` and dragged them all into her Cowork project. Nothing was added, not even the drawings stored on her laptop.

When one of the dragged items is a `\\server\share` path, Cowork adds none of them. Ingrid should drag the drawings again without that path in the selection. The individual files are then copied into the project's first folder.

Other failures are partial. If some files or folders can't be added, the app names up to three of them and counts the rest. With five failed items, Ingrid would see three names and a count of the other two.